AWS's Web Search Tool is the web search option for Claude Managed Agents on Amazon Bedrock, where the feature is in beta. An agent reaches it through Amazon Bedrock AgentCore Gateway. It matters because the two built-in web tools, `web_search` (search the web for information) and `web_fetch` (fetch content from a URL), are not available on Amazon Bedrock.